A researcher who wants Claude to search a wide space of possible hypotheses, weigh rival ones against each other, and repeat an analysis in cycles that go from fast to slow needs scientific tools behind the conversation. A library of 600+ such tools, all vetted, reaches Claude through the ToolUniverse MCP integration, which installs in the Claude Desktop App as a desktop extension.